**Limiting the Managed Agents MCP server to certain agents**

Unless it is restricted, the bearer token of the Managed Agents MCP server reaches all agents in the workspace. The old claude-cookbooks version (`cma-mcp`) worked that way, and it remains the behavior in Anthropic's claude-quickstarts version when nothing is configured. To narrow the server to chosen agents, a user of the claude-quickstarts version supplies a list separated by commas. The variable that takes this list is new with the move and is named `ALLOWED_AGENT_IDS`.